**Worked example: finding a developer's effective cap on a Claude apps gateway**

A Claude apps gateway resolves a developer's spend cap once per period: `daily`, `weekly`, and `monthly`. Within a period it takes the first that exists of a per-user override, the developer's group caps, the org default, and unlimited.

Suppose Priya belongs to two identity provider groups and these caps exist:

| Scope | Period | Cap |
| - | - | - |
| `organization` | `monthly` | $500 |
| group `contractors` | `daily` | $100 |
| group `platform` | `daily` | $150 |

**Daily.** Priya has no per-user override, so her group caps decide. The most restrictive applies, giving $100. With `admin.group_limit_mode: max` set, the least restrictive would apply instead, giving $150.

**Weekly.** No scope holds a weekly cap, so this period is unlimited.

**Monthly.** Neither a user nor a group cap exists for the month, so the org default of $500 applies.

Each period is enforced independently. If Priya passes $100 on a Wednesday, she is blocked even though her month is far below $500, and the daily cap resets at 00:00 UTC. If she passes $500 on the 20th, fresh daily allowances do not help, because the monthly cap resets only at 00:00 UTC on the first of the month. A weekly cap, had there been one, would reset on Monday at the same hour.

An administrator who later sets a `user` cap of $200 per day for Priya replaces her effective daily figure, since overrides rank first. Her monthly cap stays at $500.